Sometimes a promising way to cut Claude API spend turns out to be unavailable on the platform a project uses. Dropping it silently would invite a later reader to raise it again. The report written by `/claude-api cost-optimize` therefore names the lever and gives platform availability as the reason, in the same place where other deliberately skipped levers and their reasons are kept. That place is headed "Levers skipped".